Elena, a contract analyst, is working through the welcome steps of her company's search project in Claude. Slack is suggested to her, but each attempt to link it fails.

In Claude enterprise search, available on Team and Enterprise plans, a recommended connector that won't connect calls for four checks. An Owner must have enabled the connector at the organization level, so Elena asks one to confirm it. She also needs an active account with the service itself. Her organization's policies must not block third-party integrations. Finally, she makes sure that she completed the authentication flow properly. If all four check out and the problem persists, her next step is to contact her administrator or IT department.